For a document that teammates write jointly and that has to stay current as it changes, Claude offers a way to do the writing with both the team and Claude involved. That feature is Claude Docs, one of three templates, with Design and Slides, that Anthropic listed as being in beta on paid plans in its September 16, 2026 changelog entry.